Greta manages developer tooling at an online retailer. Her hook, a program delivered from the Enterprise Admin Console to Claude Code 2.1.336 or later, approves certain Bash commands automatically. She added `sandbox.enabled` to the console's Claude Code JSON to contain those commands, yet they still run outside the sandbox.

That key in the console's JSON doesn't turn the sandbox on. Greta has two working options:

- List hosts in **Allowed egress hosts**, with no `*` entry.
- Turn the sandbox on in the computer's managed settings.

Neither option covers every case. Whichever setting turns the sandbox on, a hook-approved Bash command still runs outside it on native Windows, or where the sandbox can't start. A command that the developer excludes from the sandbox runs outside it as well, so Greta should approve only commands she accepts running uncontained in those cases.